**Keep the request ID for refusals you can't explain**

The request ID of a refused Claude API call, found in the `request-id` header on `/v1/messages` and in `x-request-id` on `/v1/chat/completions`, is what you hand over when a billing refusal has no cause you can observe. In Claude Platform OAuth linked billing (beta), that situation looks like a correct request for a customer who is marked **Linked**. Send the ID to Anthropic support; an Anthropic account team, where you have one, is the alternative. This is the Anthropic-only cause of `403 user_profile_not_billable`.